**Approval page: what the customer sees and does**

The approval page for Linked billing (Claude Platform OAuth, beta) takes the customer through signing in to Claude if needed, selecting an organization to link, and approving. Its list holds only the organizations of the Claude account that is signed in. Whichever organization the customer selects becomes the one that pays for the requests you bill to that customer.